Generating an agenda, capturing notes, picking out action items, and following up after a call are four Zoom meeting tasks that can be done from Claude. The follow-up draws on a meeting's transcript, its summary, and the materials shared in it. These uses appear in the Claude marketplace description of Zoom for Claude, the connector that links a user's Zoom meetings to Claude.